**Q: Can a session on self-hosted Claude Managed Agents get too big to continue, or does the server just slow down?**

It can end for good. Two session-size settings on a self-hosted Claude Managed Agents server can permanently end a very long or very large session. `limits.max_event_read_bytes` caps how many bytes of one thread's events the server reads into memory. `limits.max_model_request_bytes` caps how many bytes of messages one model call can hold.

If you move either setting away from its default, use a value of at least 1 MiB. The defaults are `0` for the event read limit, meaning that it's based on the container's memory limit, and `67108864` (64 MiB) for the model request limit.